**Is `MaxIterations` a field of my request params?**

*Terse one: streaming tool runner, Claude API, Go SDK. `MaxIterations` goes in `params`, or somewhere else?*

It goes next to the request params, one level up. The beta streaming tool runner, which builds each message and runs its tool calls for you, is configured with `anthropic.BetaToolRunnerParams`. That struct's `BetaMessageNewParams` field holds the request, and `MaxIterations` is set beside it:

```go
runner := client.Beta.Messages.NewToolRunnerStreaming(
    tools,
    anthropic.BetaToolRunnerParams{BetaMessageNewParams: params, MaxIterations: 5},
)
```

Here `params` is a value of type `BetaMessageNewParams`, the same name as the field that receives it. The struct is the second argument to `NewToolRunnerStreaming`, and the first argument, `tools`, is a `[]anthropic.BetaTool`.